**Duplicate completion webhook causes a 400**

*Our render farm occasionally fires its "done" callback twice, and we forward both to Claude as tool results. The Messages API answers `was sent after the call ended`. Which one stays?*

Keep the first final result and drop the one that came after it. With async tools, your call received a running result (`status: "running"`) and then a final result, which ended it. An ended call accepts no further results, so the second callback is rejected with a 400 `invalid_request_error`.

Claude doesn't receive the dropped output. That costs nothing for a true duplicate, but if the second callback carried new information that Claude needs, return it from a later tool call, such as a call to a tool that reports the work's status.